The team behind a Claude-powered language-practice app agreed to judge speed at the 90th percentile. After an eval hill-climbing round, a developer opens the report, sees a lower number in the latency column, and is ready to declare the new configuration the winner.

That column is a mean, so it does not answer the question the team posed. Configurations are compared at the chosen percentile, which the developer computes directly from the `latency_s` values in `results.jsonl`. In Python:

```python
import json
import statistics

with open("results.jsonl") as f:
    waits = [json.loads(line)["latency_s"] for line in f if line.strip()]

p90 = statistics.quantiles(waits, n=100)[89]
print(p90)
```

Running this on the results of each configuration gives the figures to compare. The 90th percentile is this team's choice; another project would substitute whichever percentile it settled on for its latency work.